**Q: My plan for a Zoom Meeting SDK Linux bot is to do the audio processing right inside the SDK callback and call the cleanup function from there when the meeting ends. Any problem with that?**

Both parts go against the thread-safety advice in the Zoom plugin's `meeting-sdk/linux` skill. Callbacks in the Zoom Meeting SDK for Linux run on SDK threads, and the skill draws four rules from that. Keep heavy operations out of callbacks. Never call `CleanUPSDK()` from within a callback. Hand data over through thread-safe queues. Guard any shared state with mutexes. In your design, the callback should put the audio on a thread-safe queue, with the processing and the `CleanUPSDK()` call taking place outside it.